Hana leads a small TypeScript team at a property management firm. Their server has to sign in to Zoom, receive notifications when things happen there and call several parts of Zoom's API. She asks whether a single framework covers all of it.

According to the `rivet-sdk` skill in the partner-built Zoom plugin for Claude, the Zoom Rivet SDK does. The skill describes Rivet as a Node.js server-side framework for Zoom integrations, used from JavaScript and TypeScript. It bundles four things: OAuth and token handling, webhook event consumption, typed REST API endpoint wrappers, and multi-module server composition. For Hana's team, the first handles signing in, the second receives events, the third makes API calls, and the fourth combines several modules in one server. The skill points to the official docs at https://developers.zoom.us/docs/rivet/ and https://developers.zoom.us/docs/rivet/javascript/.